The performance-report skill in Anthropic's Marketing plugin handles its data source in three ways. With a marketing analytics tool connected, it tells Claude to discover which accounts and platforms are available and then pull performance data automatically. With a product analytics tool connected, Claude pulls the data automatically. With nothing connected, Claude asks the user for metrics using this prompt: "Please paste or share your performance data. I can work with spreadsheets, CSV data, dashboard screenshots described in text, or just the key numbers."